**A legitimate request needs another model's answer**

When a request with nothing harmful in it returns from the Claude API with `stop_reason` equal to `refusal`, the remedy is to try it on a different model. A developer has a choice about where that retry happens. It can be written by hand in application code, it can be left to the client, or it can be left to the server. The last two options are named client-side fallback and server-side fallback.